**The `/analyze-fx-carry` workflow**

`/analyze-fx-carry` in the LSEG Financial Analytics Plugin runs through seven steps:

1. Gather input.
2. Get the spot rate.
3. Price the forward at the target tenor.
4. Map the full carry curve.
5. Assess volatility risk.
6. Get historical spot context.
7. Synthesize the report.

Steps 2 through 6 each call one LSEG tool, in this order: `fx_spot_price`, `fx_forward_price`, `fx_forward_curve`, `fx_vol_surface` and `tscc_historical_pricing_summaries`.